**Importing a conversation that contains one-turn notes**

When a team moves a transcript from another system into a Claude API request, or writes few-shot examples, each temporary system note needs a decision. If an assistant turn and a user message come after it, scoping it to one turn means the model never sees it. So choose: send it with no `clear_at` so that it renders on every request, or drop it. Do not apply this cleanup to a conversation resent with thinking blocks that Claude returned; there, all messages and their `clear_at` values stay untouched. Both rules concern turn-scoped system messages (`clear_at: "next_user_message"`, beta `mid-conversation-system-clear-at-2026-08-21`).